Not every flaw in a test suite for a Claude application calls for a redesign. A train/test split selected by score is repaired by drawing it again. Other problems go away once values are normalised before comparison, A/B is randomised, a seed is pinned or a `status` field is added. When an eval audit finding has a remedy this small, the auditor applies it instead of only reporting it, following the rule to offer a fix and not just a flag.